A 401 that starts right after a known moment has a likely cause when Ruby code authenticates to the Claude API with an `ant auth login` sign-in. Compare the clock with the `expires` value from `ant auth status`. If that time is in the past, the Ruby client is using a sign-in that it cannot renew itself, a limit of the `anthropic` gem through at least 2.22.0. The sign-in remains good and should be kept in place of a switch to an API key. Running `ant models list` renews it.